The maintainer of a large monorepo is puzzled: his approval code says yes, yet the tool call is refused. Along with the approval, he was handing back one permission update listing 5,000 directories.

His agent uses the TypeScript Agent SDK, where the `canUseTool` callback can return `allow` with an `updatedPermissions` array. That array has a cap of 4,096 items. Each update counts as one item, and every entry in an update's `rules` or `directories` list counts as another. His single update therefore totals 5,001 items.

Over the cap, Claude Code treats the result as invalid and denies the tool call. The denial message ends with:

```text
updatedPermissions may hold at most 4096 updates, rules and directories in all.
```

The call is allowed once he returns 4,096 items or fewer, adding up updates, rules and directories together.